A solo founder knows he needs to speak with in-house lawyers at mid-market companies, but he has no names and little time to hunt for them. According to Anthropic's Founder's Playbook, Claude Cowork can take on this work. The input is the interview target profile he defined with Claude, which includes job titles, company types and seniority levels. From that profile, the guide says, Claude Cowork researches and compiles a structured list of prospects enriched with LinkedIn profiles and verified contact information. It then drafts personalized outreach emails at scale, tailoring each one to the individual's role and context. The playbook presents this as a way to automate the operational lift of building a contact list and running outreach for user interviews.